Errors, warnings, and log volume from the hour before a release form the baseline that each new release is measured against on Carvana's customer verification team. The logic for that comparison is stored as a skill in the team's repo beside its runbooks and per-alert notes, which moved know-how once held by a couple of senior engineers into version control. No one has to request the check. It runs automatically in the team's Slack channel for releases and errors, carried out by Claude Tag.